# Briefing: The Quality Standard for fsi-strip-profile Decks

**Subject.** The fsi-strip-profile skill, part of the investment-banking plugin in Anthropic's anthropics/financial-services GitHub repository, creates strip profiles: company profiles of one to four slides for pitch books, deal materials and client presentations. It contains a quality checklist in two parts, one for the first page and one for every slide.

**First page.** Four conditions apply to the opening slide. It needs a title section that gives the company name, ticker and industry. Below the title sit exactly 4 equal quadrants. Text is all bullets, with no paragraphs and a maximum of 1 line per bullet. Financials appear in a table or in a chart, never in both.

**All slides.** Seven further conditions apply across the whole deck:

- No text overflows or is cut off.
- Fonts and colors stay consistent throughout.
- Charts render correctly.
- Every item is actual data, and no placeholder text remains.
- Scaling is consistent, in $mm or in $bn but not a mix of the two.
- Sources are cited.
- The work reaches investment banking quality, which the checklist describes as "GS/MS/JPM standard".

**Related instructions.** Two directions sit outside the checklist boxes and affect what a reviewer should expect to see. When a profile includes financial projections, the skill tells Claude to show Bear/Base/Bull case scenarios in structured tables. For the creation of the PowerPoint file itself, the skill directs Claude to reference the PPTX skill.